**After adding a dependency to anthropic-sdk-java, I should regenerate the lockfiles and include them with my change, correct?**

Correct. Each module in the anthropics/anthropic-sdk-java repository keeps a checked-in `gradle.lockfile` that pins its resolved dependency graph, and the build fails in strict mode if the lock state doesn't match. Once you have changed dependencies, regenerate the lockfiles with the provided script:

```sh
$ ./scripts/lock
```

CONTRIBUTING.md then asks you to commit the updated `gradle.lockfile`s alongside the dependency change, so that the new dependency and its lock state arrive together.